**Automating alert triage inside Anthropic**

Automated alert triage and faster investigations were the aims of security tools that Anthropic's own cybersecurity team built with Claude Code as it created a threat detection platform. Anthropic also said the tools transform how security analysts work. The account was published on May 12, 2026, and came from the technical lead of Anthropic's Detection Platform Engineering team, Jackie Bow.